An announcement in the team chat of a fantasy-sports app asks junior engineers to "please pick the lower option" when signing in to the Claude dashboard. The team lead would rather have AWS enforce it.

On Claude Platform on AWS, the Anthropic-operated Claude API accessed through AWS, people enter the Claude Console by selecting the **Admin** or **Developer** role, which takes the IAM permission `aws-external-anthropic:AssumeConsole`. To limit the choice, allow that action only in an IAM statement with a condition on `aws-external-anthropic:Capability`. The value is `admin` or `developer`, so the juniors' statement uses `developer`.

The word "only" matters. Any other statement that allows `AssumeConsole` allows both roles, and a broad grant of `aws-external-anthropic:*` is one such statement. The lead should check every policy on the juniors' IAM principal for one.